Tomás, in-house counsel at a software company, decides his team will only bring claims from now on and updates that one setting. He forgets that every outside firm he listed earlier does defense work.

Anthropic's litigation-legal plugin, in the claude-for-legal repository, anticipates this kind of mismatch. Its `/litigation-legal:customize` skill tells Claude to flag the tension whenever a change would make the practice profile internally inconsistent. It gives two examples:

- A plaintiff-only side paired with a defense-only outside counsel (OC) roster.
- A "high volume" portfolio with no matter workspaces configured.

Tomás's edit matches the first. Customize changes one thing at a time, so a new value can conflict with an older answer elsewhere in the profile. Once the tension is flagged, he can update his outside counsel list as a further change.